**How to turn Claude's keyword JSON into retrieved product text (Python, Pinecone, Voyage AI)**

These steps follow the Claude Cookbook's Pinecone RAG tutorial (February 18, 2024, written for claude-2.1). RAG, or retrieval-augmented generation, supplies a model with text fetched from your own data. The steps assume three existing objects: `keyword_json`, a JSON string of search keywords that Claude produced from the user's question; `vo`, a Voyage AI client; and `index`, a connection to a Pinecone index of product descriptions.

1. **Parse the keywords.** Load the string with `json.loads` and read its `keywords` property to get a list.
2. **Embed each keyword.** Call `vo.embed` with the keyword inside a one-element list, `model="voyage-2"` and `input_type="query"`. The index was created with dimension 1024 to hold voyage-2 embeddings, so the queries use that same model.
3. **Query once per keyword.** Pass the embedding to `index.query`. Setting `top_k=3` returns the three most relevant matches, and `include_metadata=True` brings back the metadata stored with each one.
4. **Collect the text.** Loop over `search_results.matches` and append each match's `["metadata"]["description"]` value to one shared list.

```python
import json

data = json.loads(keyword_json)
keywords_list = data["keywords"]

results_list = []
for keyword in keywords_list:
    query_embed = vo.embed([keyword], model="voyage-2", input_type="query")
    search_results = index.query(vector=query_embed.embeddings, top_k=3, include_metadata=True)
    for search_result in search_results.matches:
        results_list.append(search_result["metadata"]["description"])
print(len(results_list))
```

Create `results_list` outside the loop so that matches from all keywords accumulate in it. The final `print` shows how many descriptions were gathered, and this combined list is what later goes into Claude's answer prompt.